The pipeline technician at a film post-production studio wraps the `ant` CLI, Anthropic's command-line tool, in a shell function that always appends `--limit 20`. He believes this only tunes how many rows travel per request. Then an inventory of the studio's Claude API keys stops at twenty, although the studio has more.

His belief holds for most `ant` list commands, where `--limit` is the page size and `--max-items` caps the total. The Admin API commands, which manage the organization under `ant beta:organization`, break that rule on five lists: members, invites, workspaces, workspace members and API keys. There, `--limit` itself caps the results.

```bash
ant beta:organization:users list --limit 10      # at most ten members
ant beta:organization:api-keys list --limit 20   # at most twenty keys
```

On those five lists the wrapper's fixed `--limit 20` truncates any larger inventory, so the function should stop appending it there.